**Q: When people say "agent" in Claude Managed Agents, do they mean the process that's running my task?**

No, the running instance is called a session. In Claude Managed Agents, which is in beta, an agent is a definition with five ingredients: the model, the system prompt, the tools, the MCP servers (connections to external tool providers) and the skills.

You create the agent one time and then reference it by ID across sessions. If you define a code-review agent on Monday, the sessions you launch on Tuesday and Wednesday can point to the same ID. Where those sessions run isn't part of the agent. That is configured in a separate object, the environment.